Wanjiru maintains infrastructure for a travel booking company whose agent runs on Amazon Bedrock. A product manager asks her which websites appear on the agent's allow and block lists, and she wants to answer from Terraform.

The `anthropic_beta_bedrock_agent` data source in the Anthropic Terraform provider, a public beta, retrieves a Managed Agents agent on Amazon Bedrock by its required `agent_id`. The config for the `web_fetch` tool sits at `tools.agent_toolset_20260401.configs.web_fetch` and has six read-only attributes:

- `allowed_domains` (List of String)
- `blocked_domains` (List of String)
- `enabled` (Boolean)
- `max_content_tokens` (Number)
- `permission_policy` (Attributes), the permission policy for tool execution
- `url_sources` (Attributes), which says which sources contribute URLs the tool may fetch

Wanjiru reads the two domain lists for the product manager's question and checks `enabled` alongside them. All six attributes are read-only, so this data source reports the configuration and offers no way to change it.